**`\\@`: a literal at-sign at the start of a JSON string**

`\\@` tells the `ant` CLI that a string in a JSON stdin body really begins with `@`. Without the escape, `ant` treats such a string as an `@file` reference, replaces it with the contents of the local file it names, and sends that to the Claude API. Apply the escape whenever a body can hold text you don't control.

```sh
ant beta:agents create --model '{id: claude-sonnet-5-6}' <<'JSON'
{"name": "My Agent", "system": "\\@team answer briefly"}
JSON
```